To find out which of five inherited access-rule IDs still work, a developer at a regional orchestra writes a script that attempts a sign-in with each one. He plans to sort the failures into "deleted", "retired" and "not ours". Every failure looks the same.

The IDs belong to federation rules in Workload Identity Federation, which trades an identity provider's JWT for an Anthropic token at `POST /v1/oauth/token`. A `federation_rule_id` that does not exist, one that is archived, and one the JWT is not authorized for all return the same `401 authentication_error`. One error covers the three cases to prevent enumeration, meaning nobody can discover rules by guessing IDs, so the script cannot sort them.

The Claude Console is the place to resolve it. There he confirms each `fdrl_...` ID and checks that the rule has not been archived.